Manually approve is a permission mode in Claude in Chrome, the extension that lets Claude act on web pages; the classic side panel calls it Ask before acting. Whether Claude asks for approval before clicking "send," "publish," "post," "submit," or similar action buttons depends on your request and your permission mode. To review those actions first, say so in your prompt and consider switching to Manually approve.